A 10-minute timeout used to affect recovery compaction on very large contexts in Claude Code, and release 2.1.260 ended it. That release also changed when compaction happens for Opus and Fable sessions, moving it to shortly before the 1M-token limit. The changelog lists both changes as a single improvement to auto-compact for 1M-context models.